Commit Commands is a plugin listed in the Claude marketplace on claude.com. It is meant to streamline a git workflow by supplying commands for committing changes, pushing them and opening pull requests. The plugin automates common git operations, and the commit messages it produces are AI-generated and written to match the style conventions that the repository already follows.